An engineer at a property-management company has a list of subagents that might be merged or folded into the main agent, and she cannot tell where to begin or how she would know the first move helped.

The single agent loop kit from Anthropic (anthropics/single-agent-loop-kit) answers this in the Recommend part of the check-in that follows the baseline run in Step 1. Recommend names the first change from the worklist and explains why that one was chosen. It also states what the baseline, the score of the unchanged system, says about that change. The kit's example is naming which failing task the change should fix. So if a maintenance-request task fails today, the recommendation might point to it as the task the first change is expected to repair, and the engineer has a concrete result to look for when the eval is run again.